If Anthropic staff alter the domains registered to a Claude for Government tenant, the admins of that tenant are told about it and can compare the earlier list of domains with the new one. Both lists arrive in an email to those admins, a notification that release 2026.09.24.1 introduced.